**What does the internal cost sheet from the quote-build skill actually look like?**

The quote-build skill, part of the Claude for Manufacturing plugin in the anthropics/claude-plugins-official repository, gives each operation one row inside the internal cost sheet's delimiters. Every row has ten columns: Op, Work center / cell, Rung, Path, Cutting data basis, Setup h, Run min/pc, Other rungs, Variance drivers and Toolpath check. "Rung" refers to the skill's hours ladder, which ranks the evidence behind a machine hour from 1 (a current routing) down to 4. The layout lets an estimator see where every hour came from. These columns stay internal, and the customer quote carries prices only.